# Worked example: GitHub connector use by one group in two products

An administrator on a Claude Enterprise plan asks how one RBAC (role-based access control) group used the GitHub connector in Claude Code or Cowork on 10 June 2026. The Claude API's beta Get Connector Usage endpoint answers this in one request, made with a `read:analytics` key. The filters are shown on separate lines for reading:

```
GET /v1/organizations/analytics/connectors?date=2026-06-10
  &filter[]=connector_name:github
  &filter[]=product:claude_code
  &filter[]=product:cowork
  &filter[]=rbac_group_id:{id}
```

Each `filter[]` entry is a `dimension:value` pair, and up to 100 are allowed. Entries that share a dimension are joined by OR, while different dimensions are joined by AND. The request therefore reads: connector is GitHub, AND product is Claude Code OR Cowork, AND the user is in the group. The available dimensions are `connector_name`, `product`, `rbac_group_id` and `user_id`; another one would produce a 400.

The connector value is forgiving. Case is ignored, and the display name 'GitHub MCP' would match the stored form 'github' as well. Where a row's `connector_name` is an opaque id, its `connector_display_name` matches too.

The product value comes from a fixed list: `chat`, `claude_code`, `cowork`, `office_agent` and `chat_cowork_unified`, the last being accepted only where Chat and Cowork unified is available.

For `{id}`, the administrator can supply the tagged form (`rbac_group_...`) that responses and the spend-limits API emit, or the group's bare UUID. Membership is judged at time of usage: a user matches if they held the group at any moment of the covered UTC day. To look at one person, a `user_id` filter takes the tagged `user_...` id found in responses.